The Common Room watchlist skill treats moved champions differently by fit, which it rates Strong, Possible or Poor. A champion who moved to a Strong-fit company that is not a customer is saved along with the new company, then enrolled in a champion-moved sequence through the contact-actions skill. A champion whose move rates Possible is saved and added to a "Champions — moved" segment for review.